**Routing rules and SCIM in Claude for Government**

Routing rules and SCIM are the two ways that Claude for Government user accounts get created. A routing rule creates a person's account at their first sign-in, while SCIM creates accounts ahead of time. Routing rules also explain a common problem: if single sign-on works but users are told they haven't been added to an organization, a routing rule must cover those users. The Readiness page is another place to check.